**Egress policy changes on a Kubernetes MCP tunnel in Claude Enterprise**

The egress policy is one of the `networkPolicy` values of a Claude Enterprise MCP tunnel installed on Kubernetes. A change to it, or to any other `networkPolicy` value, applies to the running pods immediately. That timing carries a risk: a wrong egress rule cuts the pods' connections before any rollout check takes place. Check an edited egress policy first, and deploy it only after that review.